**I just became an admin for our Claude Enterprise org, and nobody can tell me how many plugins we have or who's allowed to run them. Is there a programmatic route?**

Yes, the Plugins API covers both questions. Claude Enterprise organizations can use it for three jobs: taking an inventory of their plugins, controlling who can use each plugin, and publishing new plugin versions from their own pipelines. The first two match your situation.

The Plugins API came out of beta on December 14, 2026, and stopped requiring the `ce-plugins-2026-09-01` beta header. If you leave that header off, your request must include a valid `anthropic-version` header.